The MCP server is the component that makes the actual external API call in a Model Context Protocol (MCP) integration with a service such as GitHub. After receiving a CallToolRequest from the MCP client, it calls the GitHub API. GitHub responds with data, such as repository information, and that response flows back through the MCP server to the client as a CallToolResult.